A firm with two customer offerings, such as one managed service and one constrained product, files two separate applications with Anthropic, and neither can be edited or withdrawn once submitted. For each one, the CVP-approved firm reads the Anthropic Cyber Defender Program Requirements for that offering and its tier, fills in the form, confirms the terms, accepts the Anthropic Cyber Defender Partner Addendum, and submits. The form is reached by selecting "Register an offering" under Cyber Productization in the Verification Portal. This is the external use application of the Cyber Verification Program (CVP).